# Plugin server sign-in storage on Windows and Linux

Plugin server sign-ins in Claude Desktop on 3P are the sign-ins that users make to the remote MCP servers a plugin declares in its `.mcp.json` file. On Windows and Linux, the app stores them in a file, and that file isn't encrypted. Administrators deploying plugins with OAuth servers to those two platforms should be aware of this storage behavior.